**What a token endpoint receives from Claude Tag**

A form-encoded HTTPS `POST` asking for JSON back is what arrives at your OAuth 2.0 token endpoint when Claude needs an access token. Its headers are `Content-Type: application/x-www-form-urlencoded` and `Accept: application/json`, and Claude's identity token travels in the `assertion` field:

```text
grant_type=urn:ietf:params:oauth:grant-type:jwt-bearer&assertion=<identity token>[&resource=<resource>][&scope=<scopes>]
```

Expect `scope` and the RFC 8707 `resource` field to be missing unless an admin filled them in while connecting the server. This request is the standard JWT bearer grant defined by RFC 7523, which Claude Tag uses for its authorization server connections.